**Getting a proposal from Claude Code before files change**

Sometimes you want Claude Code to study a codebase and tell you what it would change before it touches anything. A large feature is a typical case: you would rather see the intended changes laid out than discover them afterward. The feature for this is plan mode, where Claude's instructions are to research and leave source files unedited. Its output is a plan for your review, built from reading the code and identifying the required changes.